**Why removed programs can reappear on an SSH remote machine**

An admin who deletes Claude Code and its helper from a Linux or macOS remote machine may find them installed again. Claude Desktop, whose SSH sessions run Claude Code on a remote machine, puts both programs back at its next connection, and it can make that connection without the user doing anything. For that reason, the first step in removing Claude Code and the helper (the `server` process) for one user is quitting Claude Desktop on every computer that the user connects from.